Understanding the rule format comes first when Claude toggles hookify rules, so the instructions begin by having it load a skill named `hookify:writing-rules`. Those instructions belong to the configure command of the hookify plugin, in the anthropics/claude-plugins-official repository. The tools that the command permits are `Glob`, `Read`, `Edit`, `AskUserQuestion` and `Skill`, and the command file names all five under `allowed-tools`.